**Q: We don't have any connectors set up, just a pile of board decks on a laptop. I'm assuming the `ai-readiness` skill only works through a data room or SharePoint connection, so we're stuck?**

You are not stuck, because a connected system is only one of three options. The first step of the `ai-readiness` skill, in the private-equity plugin of Anthropic's anthropics/financial-services repository, tells Claude to ask where the portfolio materials live rather than assume. It offers MCP servers (a data room, SharePoint, Google Drive, or a portfolio-ops database if one is connected), local files (a folder path on disk holding quarterly decks, financials and board packs), or file uploads (PDFs, PowerPoint or Excel dragged directly into the conversation). Your board decks could go in by folder path or by upload.